A deal can appear dormant in HubSpot while emails and meetings about it have gone unlogged. Anthropic's worked cleanup scenario shows this case: the deal's `notes_last_updated` date is 22 days old, yet a more recent email and meeting turn up when mail and calendar are checked. The response is a proposal to log that email and that meeting as activities on the deal, pending approval. This last-activity check is the first review item in the example for the Small Business plugin's crm-autopilot skill.